**The Sentry autofix host closed its own pull request and left a comment. Why would it do that?**

Its end-of-session recheck fails closed, and the comment names which of two cases applied. Commits may have landed after the pull request opened and no longer pass inspection. That is possible only if revoking push access failed, so look for "could not revoke push access" in the log, then read those commits and the Sentry event. Otherwise, GitHub could not be read three times in a row: check the commits and reopen the pull request.

A separate `open_pull_request` error, "No commits between", means the push failed or went to another branch. Read the session in the Console. A rejected push to the base branch is the protection working.